Can a site allowlist keep an agent from typing something you want kept internal into a search? On Claude Managed Agents (beta) it cannot. The `allowed_domains` list governs where results come from, while the query can contain anything the agent puts in it. To see queries before they go out, require approval for each one by setting `always_ask` on `web_search`. An agent that handles no data of that kind can run the tool with `always_allow`.